# Design note: storing monthly project spend

**Context.** A finance dashboard keeps monthly cost per project, drawn from the Usage and Cost Analytics API on Claude Platform. The API is in beta under the header `analytics-usage-cost-2026-08-24`.

**Decision 1: stored months stay open to revision.** There is no fixed date on which a month becomes final. We considered locking a month once its rows summed to the total and `data_refreshed_at` fell after the month's end, and rejected the idea, because a month can pass both tests and remain incomplete.

**Decision 2: the organization's total is saved beside the rows.** When a later fetch differs, the saved total guides the explanation. A changed total means that usage and cost were revised under the API's data freshness rules. Movement between projects leaves the total as it was, and it can affect some usage from before December 15, 2026 (UTC).

**Decision 3: a project record can hold two IDs.** After a project is upgraded, reports can list it under both a `claude_proj_` ID and a `chan_` ID. The schema allows both to point to one record.

**Decision 4: name lookups for `claude_proj_` IDs aren't tied to the report month.** Get Chat Project Usage skips projects without chat activity from `starting_date` to `ending_date` (Java and PHP: `startingDate`, `endingDate`; C# and Go: `StartingDate`, `EndingDate`). A project whose chats fall outside the month can be named with a wider range, so the lookup job starts at January 1, 2026, the earliest start allowed.